**In the Cursor moon-landing test, Claude Fable 5's first flight only reached low orbit. Wasn't that the same failure Opus had?**

It looked that way at first, but it was deliberate. Cursor's Nate Schmidt gave Claude Fable 5 the same prompt he had given Claude Opus in a space-flight simulator: build a rocket and land it on the moon. The rocket parked in low orbit and came back down. Reading the transcript, Schmidt found the model had chosen an initial mission to collect telemetry that would inform the next trip. A few attempts later a lander was on the moon. According to Anthropic's July 2026 customer story, the whole run took a couple of hours, against Claude Opus's twelve-plus hours with no result.